# Code review: a project file that pins the Anthropic C# SDK

A pull request moves a shared C# library from version 0.2.0 of the Anthropic C# SDK, the client for the Claude API, to a NuGet reference. The description says that the library will use the SDK's Foundry client.

```xml
<PropertyGroup>
  <TargetFramework>netstandard2.0</TargetFramework>
</PropertyGroup>
<ItemGroup>
  <PackageReference Include="Anthropic" Version="10.0.1" />
</ItemGroup>
```

**Package name: correct.** The C# package was renamed to `Anthropic` in 10.0.1 (2025-11-18). That release also turned on NuGet publishing and changed the README to cover NuGet rather than GitHub alone.

**Version against target framework: change needed.** This library targets .NET Standard 2.0, which the SDK began supporting in 10.4.0 (2025-11-25). The pinned 10.0.1 predates that support.

**Version against Foundry: change needed.** The Foundry client was added in 10.1.0. That release shares the date 2025-11-18 with 10.0.1, so the two are easy to confuse.

Both problems are solved by 10.4.0:

```xml
<PackageReference Include="Anthropic" Version="10.4.0" />
```

**Missing source changes.** The pull request touches only the project file, yet leaving 0.2.0 means absorbing the four breaking changes of 10.0.1. Please check each of them:

- Values that were `DateTime` became `DateTimeOffset`.
- Service namespaces were flattened, so imports may need editing.
- Some types were renamed.
- In some properties, null began to be interpreted as omitted.